**A single-field assistant can still be promptable**

Consider a legal research assistant on Claude Platform whose system prompt tells Claude to stay within that field. Customers ask questions in their own words and read Claude's answers as written. Despite the narrow subject, this offering is promptable, meaning that both instructions and output are treated as open-ended. The system prompt states a limit, but stating one is not enough to change the classification. For the assistant to become non-promptable, the product itself would have to enforce a restriction on what customers can enter, what they get back, or both. Those enforcing controls are guardrails.